**Q: How do I stop the API from asking my MCP server for its tools again on later turns of the same conversation?**

Replay the listing it already gave you. Under the `mcp-client-2026-09-15` beta, on the Claude API and Claude Models on Google Cloud (Anthropic managed), a response that involved fetching a server's tool list starts with one `mcp_tool_listing` block per server fetched. Two steps make later requests reuse that list instead of querying the server:

1. Send the assistant message back exactly as it came, with the `mcp_tool_listing` blocks still in it.
2. Keep the `mcp-client-2026-09-15` header on every request that carries such a block.

If your history store saves only the text of assistant turns, change it to save the whole message.